Anthropic's article "Building agents with Agent Skills: Equipping agents for specialized work," dated January 22, 2026, listed three changes since late 2024. MCP had become the standard for agent connectivity, with rapid adoption from industry leaders and the developer community. Claude Code had launched as a general-purpose coding agent. Anthropic had also launched the Claude Agent SDK, which the article said "now provides a production-ready agent out of the box."